Finding out which granular OAuth scope goes with a given Zoom API endpoint is a lookup task, and the Zoom plugin for Claude ships a set of endpoint-to-scope tables for it. Those tables cite Zoom's own developer documentation on granular OAuth scopes as their origin. In Anthropic's knowledge-work-plugins repository on GitHub, they are kept in the plugin's OAuth skill, at `partner-built/zoom-plugin/skills/oauth/references/granular-scopes.md`.